**Passing an environment variable to shell commands in a cloud thread**

Shell commands in a Claude Code project's cloud threads get environment variables from the project's cloud environment, so define a needed variable there. A value committed to a repository's settings won't arrive, even when that repository is added to the project, because cloud threads don't apply `env` from `.claude/settings.json`. This holds for Projects, the public beta feature on Pro, Max, Ultra, Team, and Enterprise plans.